The final path of a local Zoom recording arrives in a callback, after the recording has been stopped. According to the Zoom plugin's Windows Meeting SDK example, the app learns the location from the listener method that fires when MP4 conversion completes:

```cpp
virtual void onRecording2MP4Done(
    bool bsuccess,
    int iResult,
    const zchar_t* szPath
) override;
```

An app therefore waits for `onRecording2MP4Done` once the stop call has returned `SDKERR_SUCCESS`. That stop call is `IMeetingRecordingController::StopRecording()`:

```cpp
SDKError err = g_recordController->StopRecording();
```